Anthropic's Code Modernization Playbook is a guide for technical leaders. It says that it delivers actionable strategies for identifying modernization opportunities with high ROI (return on investment) that align with strategic business objectives. The playbook also sets out to show readers how to build business cases that secure executive buy-in and funding, by quantifying both the costs of inaction and the value of transformation.